**Q: How does `ant apply` know that a file matches an agent it already created? And does it matter where I run it the first time?**

It knows through `claude-lock.json`, and the location does matter. The Anthropic CLI's `ant apply` (`ant` 2.18.0 or later) records the ID of each Claude Managed Agents resource in that lock file. The first run writes it in the directory where the command is run, so run it from the repo root.

Commit the file afterwards. Later runs rely on it to update the same resources rather than create duplicates, and CI should run from the directory that holds it.

```sh
ant apply agents/summarizer.md environments/cloud.yaml   # first run, from the repo root
ant apply   # later: reconcile every file the lock tracks
```